Sometimes a Claude Enterprise (claude.ai) member should be signed out everywhere while still belonging to the organization. Calling `DELETE /v1/organizations/users/{user_id}` would go too far, since that request takes the person out of the organization. The Admin API call that fits is the sign-out endpoint, currently in beta:

```
POST /v1/organizations/users/{user_id}/sign_out
```